The `expires_at` timestamp on a paused response is not the deadline for answering a programmatic tool call on the Claude API. In programmatic tool calling, Claude's code runs in a code execution container and waits for the application to return each tool result. That code stops waiting after about 4 minutes, and `expires_at` falls after the call times out. Applications should respond to each call as soon as they can and consider making tool execution faster.